Operating a browser is work you can skip when Claude only needs to read pages you point it to or track down sources online. For those jobs Claude Platform has lighter options that the API executes itself: the web fetch tool and the web search tool, both server tools. The browser use tool is the heavier path, since the developer has to run the browser that Claude acts in.